Whether a developer calls Claude through Claude Models on Google Cloud (Google managed) or through Claude Models on Google Cloud (Anthropic managed), the object to link to the Anthropic organization stays the same. Both variants fall under a linked Google Cloud project, one of the three kinds of linked cloud account. Linking shows Anthropic that the organization administers the project, and each Anthropic program still needs its own approval before it can apply.